# Code review: a timestamp inside a cached system prompt

A pull request adds prompt caching to a claims assistant built on the Claude API with the Anthropic Python SDK. Prompt caching reuses an already-processed prefix across calls. `client` is an `anthropic.Anthropic()` instance, and `MODEL`, `TOOLS` and `SYSTEM_PROMPT` are project constants.

```python
from datetime import datetime

def ask(question):
    stamped = f"Current adjuster session started: {datetime.now().isoformat()}\n\n" + SYSTEM_PROMPT
    return client.messages.create(
        model=MODEL,
        max_tokens=512,
        tools=TOOLS,
        system=[{"type": "text", "text": stamped, "cache_control": {"type": "ephemeral"}}],
        messages=[{"role": "user", "content": question}],
    )
```

**What is right.** The `cache_control` marker on the system block is a breakpoint. Placing one after the static content is how a request declares which prefix to cache.

**Blocking issue.** The block is not static, because `datetime.now()` returns a new value on every call. Each request therefore has a different cache key and cache reads remain at zero. Dynamic content of this kind is the most common way to break the cache, and a request ID or user name in the system prompt does the same damage. Please check the descriptions in `TOOLS` for such values too.

**Requested change.** Freeze the system text so that it is byte-stable, and send the timestamp in the user turn, below the breakpoint:

```python
def ask(question):
    return client.messages.create(
        model=MODEL,
        max_tokens=512,
        tools=TOOLS,
        system=[{"type": "text", "text": SYSTEM_PROMPT, "cache_control": {"type": "ephemeral"}}],
        messages=[{
            "role": "user",
            "content": f"[session_started={datetime.now().isoformat()}]\n{question}",
        }],
    )
```

No information is lost to the model. In the Claude Cookbook's cost optimization demo (August 9, 2026) on an Opus model, this move cut two calls from $0.1712 to $0.0966, which was 44% cheaper.